A research economist at an aid group tracks how markets shift in a fragile country. Each new dataset costs her days, and she rarely gets to run the same analysis twice.

Prosper Global, a global humanitarian organization, reported a comparable case from its Sudan research. In Anthropic's "Claude for Nonprofits" Q&A, AI Solutions and Delivery Manager Nayid Orozco said a market dataset analysis was compressed from about a week to a day and a half with Claude. Orozco added that otherwise it would have taken a very different and less rigorous form, if it was possible at all.

The part most relevant to the economist is what remained afterward. The processing script that came out of the work went into production. Orozco said it allows repeated analysis that will build a larger understanding of market disruption and shifts in one of the most vulnerable places in the world.